**Briefing: the retirement of Claude Sonnet 4.5 on the Claude API**

Anthropic posted a changelog entry on September 30, 2026 marking Claude Sonnet 4.5 as deprecated. The entry, titled "Claude Sonnet 4.5 retires on November 30", was listed under the Engineering department and applied to the API account type. It set the model's retirement on the Claude API for November 30, 2026, two months after the announcement.

**Which model is affected.** On the API, Claude Sonnet 4.5 goes by the model ID `claude-sonnet-4-5-20250929`. A model ID is the string that an application uses to name the model it is calling, so this is the identifier that marks an application as affected.

**What the deadline means.** Anthropic's notice said that applications still calling this model need to change before November 30, 2026 in order to keep working. Deprecation and retirement therefore fall on different dates: the model was declared deprecated on September 30, and retirement was scheduled for November 30, leaving the weeks between them for making the change.

**How affected users find out.** Besides publishing the changelog entry, Anthropic said that anyone affected hears from it by email.

**Key details**

- Model: Claude Sonnet 4.5
- Model ID: `claude-sonnet-4-5-20250929`
- Deprecation announced: September 30, 2026
- Retirement on the Claude API: November 30, 2026
- Direct notice to those affected: email from Anthropic